**Q: For our cost forecast I multiplied every token in a Claude Managed Agents multiagent session by the coordinator's Claude Opus 5.6 price. A reviewer says that overstates the bill, since one subagent runs on Claude Haiku 5.5. Who's right?**

Your reviewer. In Managed Agents (beta), the coordinator's roster is the list of agents it may delegate to, and each entry for a separate agent is just a reference to it. The worker still runs with the `model`, `system` prompt and `tools` from its own definition, and its tokens are charged at its own model's rates. Split the forecast in two: the Haiku worker's tokens at Claude Haiku 5.5 rates, and the coordinator's at Claude Opus 5.6 rates. Copies spawned from a `{"type": "self"}` entry use the coordinator's model, so they belong on the Opus line.